**When Claude may use a Microsoft 365 tool without asking**

Claude may run a Microsoft 365 connector tool with no request to anyone beforehand, and that can happen in some scheduled tasks as well as in "Automatically approve" mode. The condition is the tool's setting. Anthropic, in its changelog entry on Microsoft 365 write tools turning on by default, ties this behavior to tools that are set to "Always allow."